**`edit_document`: a find-and-replace MCP tool**

`edit_document` is an example tool, written for version 1 of the MCP Python SDK, that replaces text in a document. It takes three `str` parameters (`doc_id`, `old_str` and `new_str`), each with a pydantic `Field` description. Below, `mcp` is a `FastMCP` server and `docs` maps document IDs to content strings.

```python
@mcp.tool(
    name="edit_document",
    description="Edit a document by replacing a string in the documents content with a new string."
)
def edit_document(
    doc_id: str = Field(description="Id of the document that will be edited"),
    old_str: str = Field(description="The text to replace. Must match exactly, including whitespace."),
    new_str: str = Field(description="The new text to insert in place of the old text.")
):
    if doc_id not in docs:
        raise ValueError(f"Doc with id {doc_id} not found")

    docs[doc_id] = docs[doc_id].replace(old_str, new_str)
```

The description of `old_str` informs the model that the match has to be exact, whitespace included.